Suppose a Claude Code plugin needs Node.js packages before it can work. If it ships through a marketplace, Claude Code may already handle the job, since eligible Node.js package dependencies are installed automatically at the time the plugin is cached. Otherwise, a hook or skill can look for `${CLAUDE_PLUGIN_DATA}/node_modules` the first time the dependency is used and run `npm install` on a miss. This check-then-install pattern is needed because the one-time installation event, the `Setup` hook, doesn't fire on every launch and can't be the plugin's only mechanism.